# Reading the TypeScript sample policy line by line

A URL policy lets the TypeScript SDK's browser toolset (beta) refuse a `navigate` call before your driver acts on it. This sample admits a blank page and two sites with their subdomains.

```typescript
import { type BetaURLContext, ToolError } from "@anthropic-ai/sdk/helpers/beta/toolsets";

const ALLOWED_HOSTS = ["example.com", "iana.org"];
const SCHEME_PREFIX = /^[a-z][a-z0-9+.-]*:/i;

function isAllowed(url: string): boolean {
  if (url.toLowerCase() === "about:blank") {
    return true;
  }
  const withScheme = SCHEME_PREFIX.test(url) ? url : `https://${url}`;
  const parsed = URL.parse(withScheme.replaceAll("\\", "/"));
  const host = parsed?.hostname ?? "";
  const listed = ALLOWED_HOSTS.some((name) => host === name || host.endsWith(`.${name}`));
  return (parsed?.protocol === "http:" || parsed?.protocol === "https:") && listed;
}

function urlPolicy(ctx: BetaURLContext, url: string): void {
  if (!isAllowed(url)) {
    throw new ToolError(`blocked: ${url} is not on an allowed host`);
  }
}

const browser = new MyBrowser(backend, { urlPolicy });
```

`MyBrowser` is a driver class extending `BetaAbstractBrowserToolset20260801`, and `backend` wraps the browser.

- **`SCHEME_PREFIX`** is a case-insensitive test for a leading scheme. It matters because a supported model such as `claude-opus-5-6` may send only `example.com`. The driver's `navigate` receives that original string too, so it should prepend `https://` under the identical test. The browser then opens the same URL that was checked.
- **`replaceAll`** mirrors browsers, which treat `\` as `/` in web URLs.
- **`URL.parse`** extracts the host and protocol. The Python version uses `urlsplit`.
- **`listed`** accepts an exact host match or a subdomain.
- **`throw new ToolError`** refuses the URL. Returning nothing allows it.

## Where the sample stops

The code isn't production grade. A real policy has to plan for hostnames and URLs taken from page content, which an attacker can choose. It must parse each URL as the browser would, never with a plain string split, and refuse schemes the driver shouldn't open. Links, forms, redirects, and page-initiated requests need handling in the driver, the only place they are visible. Container egress rules cover what no URL check can see.